**Checking a plugin script against the live service**

When a contributor needs to see whether an @claude plugin's helper script works against the actual service, the method is to put the needed values in environment variables and execute the script itself. A search script, for example, is tried like this, with both exported values being placeholders to replace:

```sh
export GLEAN_BASE_URL="https://your-company-be.glean.com"
export GLEAN_API_TOKEN="your-token"
enterprise-search/skills/enterprise-search/scripts/es_search.sh "test query"
```

The script is `es_search.sh` from the enterprise-search plugin, and the example comes from the CONTRIBUTING.md of anthropics/claude-tag-plugins.